Over one day, a home cook wants Claude's help three times: while reading a confusing recipe step, while her hands are covered in dough, and while idly holding her iPhone. Each time, she would rather not open the Claude app.

The "Ask Claude" intent in Claude for iOS, a standalone way to send Claude questions or tasks on iOS 18 and above, covers all three moments. For the recipe step, she selects the text and uses the Share menu to send it directly to Claude. With floury hands, she asks Siri to "Ask Claude", and Siri prompts her for a message. With the phone in hand, she types "Ask Claude" in Spotlight search to send a query quickly.

Whichever route she takes, the messages count toward her overall Claude usage limit.